Closing the month from exported files remains possible for a small business working with Claude: CSV exports and uploaded statements are enough to reach a full month-end close. Connectors to systems such as QuickBooks, Xero, Shopify or Ramp were added as further sources, and the upload route continues to exist beside them. The skill that offers both routes is month-end-prep, found in the Small Business plugin by Anthropic.